**What does Claude fast mode cost per model?**

Fast mode, the higher-throughput option enabled with `speed: "fast"`, has these prices in USD per million tokens (MTok):

| Model | Input | Output |
| --- | --- | --- |
| Claude Fable 5.2 | $16 | $80 |
| Claude Mythos 5.2 | $16 | $80 |
| Claude Opus 5.6 | $8 | $40 |
| Claude Opus 5.5 | $8 | $40 |
| Claude Opus 5 | $10 | $50 |

Claude Opus 5.6 and Claude Opus 5.5 share the lowest pair of rates, Claude Fable 5.2 and Claude Mythos 5.2 share the highest, and Claude Opus 5 falls between them. Prompt caching and data residency multipliers apply on top. On Claude Models on Google Cloud (Google managed), Google Cloud sets the fast mode prices.